With HubSpot connected, the review-reputation skill in Anthropic's Small Business plugin fetches open and recently closed tickets, plus any feedback submissions. It regards zero tickets as a legitimate state for a new or small portal. In that case Claude records `HubSpot tickets: 0` and moves on. A connector problem is flagged only when authentication itself fails.